**Q: What do I need to gather before running `/where-things-live`? And does it work with memory off?**

There are no documents to gather. This Claude for Nonprofits skill, used in Claude Cowork to map where your organization keeps its records, needs only a general sense of where your team stores each kind of record. On the setup side, you need memory turned on and a task that runs in the cloud. The skill does run without memory, but the map isn't saved for later chats. Since the purpose of the map is to guide future tasks, turn memory on before you begin.